After reading on GitHub about a pane that shows uncommitted changes beside the transcript, a hobbyist programmer searches the anthropics/claude-code repository's marketplace to install it and finds no listing.

The feature is `/diff`, provided by the `diff` mod. Mods are Claude Code plugins whose behaviour lives in a hooks module, and seven of them ship inside Claude Code: `sec-default`, `diff`, `telemetry`, `agents-md`, `privacy`, `hipaa-default` and `easel`. The repository's `mods/` folder holds their source, published as it is built into the binary.

None of these mods is listed in the repository's marketplace. According to the mods README, the copies that matter are the ones already in a user's Claude Code, where `diff` is built in. To read the mod running from source, he can start Claude Code this way:

```
claude --plugin-dir mods/diff
```